**I created a plugin over the API and never told it which marketplace to use. Where did it end up?**

It went into the library marketplace. In the Claude Enterprise Plugins API, that is the destination whenever `POST /v1/organizations/plugins` is sent without `marketplace_id`.

To upload into a specific marketplace instead, look it up first. This call finds organization marketplaces whose source is `manual`:

```http
GET /v1/organizations/plugin_marketplaces?owner_type=organization&source=manual
```

Take the ID of the one you want and pass it as `marketplace_id` when you create the plugin. The `source=manual` filter matters because marketplaces synchronized from Git accept no uploads. The lookup works with the `read:plugins` scope on an Enterprise Admin API key, and the create call needs `write:plugins`.